The Chart.js line chart in the build-dashboard skill, part of the data plugin in Anthropic's knowledge-work-plugins repository, sets `interaction` to `mode: 'index'` with `intersect: false`. Its legend is placed at the top with `usePointStyle: true` and `padding: 20`. The x-axis grid is hidden and the y-axis has `beginAtZero: true`. Tooltip labels and y-axis ticks both pass through callbacks that call the skill's `formatValue` helper with `'currency'`.

```javascript
interaction: {
    mode: 'index',
    intersect: false,
},
plugins: {
    legend: {
        position: 'top',
        labels: { usePointStyle: true, padding: 20 }
    },
```